Every Monday a few new hires start at Grace's company, and she asks each of them by hand to join the Claude Platform organization. She wants her Python onboarding script to handle this, and to withdraw a request made by mistake.

Organization invites are managed with `client.organization.invites` in the Anthropic Python SDK. `create(**params)` (POST /v1/organizations/invites) and `retrieve(invite_id)` (GET /v1/organizations/invites/{invite_id}) return an `OrganizationInvite`. `list(**params)` (GET /v1/organizations/invites) returns `SyncPage[OrganizationInvite]`. `delete(invite_id)` (DELETE /v1/organizations/invites/{invite_id}) returns `InviteDeleteResponse`.

```python
# client is the SDK client; the params dicts hold request parameters
invites = client.organization.invites
invite = invites.create(**create_params)
invite = invites.retrieve(invite_id)
page = invites.list(**list_params)
result = invites.delete(invite_id)
```

The SDK's method reference lists no update method for invites, so Grace's script has no edit step and uses only these four calls.